"Getting started with code modernization" is Chapter 07 of The Code Modernization Playbook, a guide published by Anthropic. The chapter argues that technical expertise alone does not make a modernization effort succeed, and that strategic planning and an honest assessment of the organization's capabilities are also required. It says an organization must understand three things before launching a transformation initiative: its current state, the resources available to it, and the roadblocks it may meet. The stated aim is modernization that delivers meaningful business value rather than adding technical debt.